A client that polls for MCP events never announces that it has finished, so upstream listeners created on its behalf could leak. The non-normative SDK guidance of SEP-3415, the MCP Events Extension created 2026-10-05, prevents this by timing out inactive pollers. First sight of a key in an `events/poll` request triggers `on_subscribe`, repeat polls extend its life, and `on_unsubscribe` runs if the window ends with no renewal. Poll subscriptions handled this way are called leased.